**Q: What are the exact rules `ant apply` uses to decide a file is a Managed Agents resource?**

When the Anthropic CLI's `ant apply` (`ant` 2.18.0 or later) walks a directory, a file counts as a Claude Managed Agents resource if any one of these holds:

- It has a top-level `type:` key.
- It sits directly in `agents/`, `environments/`, `memory_stores/`, `vaults/` or `deployments/`.
- Its filename is, or starts with, `agent`, `environment`, `memory_store` or `deployment`.

Any directory holding a `SKILL.md` is also picked up, as a skill.

For the filename rule, the kind has to come first. `agent.md` and `environment_staging.yaml` match, while `staging-environment.yaml` does not. Vaults are absent from the filename list, so a vault file outside `vaults/` needs `type: vault`.